To authenticate a request that removes a user from a workspace through the Claude API, Anthropic's curl example passes an API key as a bearer token. The key is held in the shell variable `$ANTHROPIC_API_KEY`, and the resulting header is `Authorization: Bearer $ANTHROPIC_API_KEY`. The beta Delete Workspace Member example sends it as follows:

```bash
curl https://api.anthropic.com/v1/organizations/workspaces/$WORKSPACE_ID/members/$USER_ID \
    -X DELETE \
    -H 'anthropic-version: 2026-10-21' \
    -H "Authorization: Bearer $ANTHROPIC_API_KEY"
```